Priya designs interfaces for a budgeting app. Some of her animations already exist and need changes, one has to be made from a written brief, and she would like to see how each result looks along the way.

The Jitter connector for Claude handles all three needs inside Jitter, a motion design platform. With it, Claude can do the following:

- Create new Jitter files and animations from ideas and briefs.
- Browse, inspect and edit existing files and animations.
- Capture screenshots of artboards or layers to preview the results.

For the new piece, Priya gives Claude the brief and asks for an animation. For the older ones, she names the file and describes the change, in the manner of the listing's example: “Find my Launch Campaign file, make the animations more dynamic”. She can then ask for a screenshot of an artboard or layer.